From 285 up to 675 tokens is the range of automatic tool overhead across seven Claude Opus models on the Claude API when a request provides a tool and `tool_choice` is `auto` or `none`. The low figure belongs to Claude Opus 5.6, followed by 286 for both Claude Opus 5.5 and Claude Opus 5, then 290 for Claude Opus 4.8. A middle group holds 496 for Claude Opus 4.5 and 497 for Claude Opus 4.6. The 675 belongs to Claude Opus 4.7. Each number measures the tool use system prompt.